Ingrid runs an internal help desk, and developers keep sending her Claude Code screenshots with slightly different complaints about length. She has been opening a separate ticket category for each wording.

One category is enough, because Claude Code treats them all as request errors. The two base messages are `Prompt is too long` and `Input is too long for requested model`. Variants include:

- `Prompt is too long · automatic compaction failed:`
- `Prompt is too long · the provider said:`
- `Prompt is too long · compacted`
- `Compacted, but the messages alone are still`
- `Compacted, but nothing more can be compacted`

Several of these mention compaction, the shortening of a conversation that `/compact` performs. Ingrid can tag the whole family as request errors and keep it apart from the server, authentication and network errors that Claude Code also reports.